**Ask the platform columnist: "Where did my thinking budget setting go?"**

*Dear columnist, I learned Claude from an older tutorial that put `budget_tokens` in every call. I am now building with Managed Agents and can't find the setting. When I tried the tutorial's request on a Claude 4.7 model through the Messages API, I got a 400. Is my account broken? — Puzzled in Porto*

Dear Puzzled,

Your account is fine. The tutorial taught extended thinking, a legacy feature with a narrow job: obtaining reasoning from an earlier model that lacks adaptive thinking. You attach a token budget to each request, and Claude thinks against it ahead of the answer.

The 400 is the documented response. Extended thinking, meaning `thinking.type: "enabled"` with `budget_tokens`, is deprecated, and Claude 4.7 and later models refuse requests that use it. Rewrite the request to use adaptive thinking, the recommended alternative.

You can stop searching Managed Agents for the budget, since only the Messages API lets you set one. The control to use there is effort, set on the agent's model. If your agent runs on a Claude 4.5 model, Managed Agents enables manual thinking by itself with a fixed budget that you can't alter. Newer models get adaptive thinking.

Much of what you learned remains useful. Extended thinking is one special case of Claude's general thinking feature. Thinking blocks, their summaries, signatures and the way thinking is billed work under extended thinking as they do for all thinking.